Anthropic's access to a retired Google Cloud bucket can come back after you remove it if automation is still running the Terraform setup file. For that reason, the last step of leaving customer-owned storage in the Enterprise Frontier Safeguards (EFS) beta begins with stopping every such pipeline, and only later removes Anthropic's grants. The command that would recreate them is `terraform apply`.